**Auditing schemas before a Claude Opus 5.6 migration**

Before pointing structured outputs or strict tool use at Claude Opus 5.6, go through every schema and ask whether each keyword belongs to JSON Schema. Most that don't will cause the request to fail with a 400 error, including ones your application sent successfully to Claude Opus 5.5. Remove or swap out what you find. One keyword to search for in particular is:

```text
nullable
```